**When is it worth setting `ApiKey` myself versus letting the Claude C# client sort out auth?**

Rarely. The Anthropic C# SDK gives you two constructions, and the default is the one preferred for local development:

```csharp
using Anthropic;

AnthropicClient client = new();
```

It resolves credentials from the environment: `ANTHROPIC_API_KEY`, or `ANTHROPIC_AUTH_TOKEN`, or an `ant auth login` profile.

The second form, `new() { ApiKey = ... }`, is only for cases where you must inject one specific key:

```csharp
AnthropicClient client = new() {
    ApiKey = Environment.GetEnvironmentVariable("MY_API_KEY") ?? throw new Exception("MY_API_KEY is not set")
};
```

Never hardcode the key, whichever form you use. Also note that setting `ApiKey`, even to null, stops the client from reading an `ant auth login` profile.